**404 and 409 errors from Update Slack Channel**

Update Slack Channel, the beta Claude API endpoint that changes a Slack channel's Claude Tag settings, has three specific error codes with status 404 or 409. They appear in the `error.details.error_code` field of the response body:

- `environment_not_found` (HTTP 404)
- `slack_channel_set_up_environment_not_found` (HTTP 404)
- `slack_channel_set_up_settings_conflict` (HTTP 409)

The endpoint's route is `POST /v1/organizations/claude_tag/slack_channels/{id}`.